# How `claude plugin validate` chooses what to check

In Claude Code, `claude plugin validate <path>` examines a plugin manifest, a marketplace manifest, or a set of component files, meaning skills, agents, and commands. Its exit code is meant for CI jobs to act on. The path may be a manifest file. When it is a directory, the command inspects the contents and works through an order of preference.

The marketplace manifest, `.claude-plugin/marketplace.json`, comes first. If it is absent, the plugin manifest, `.claude-plugin/plugin.json`, is validated. A directory can hold both files, and Claude Code v2.1.289 or later then validates the marketplace together with the plugin's manifest and component files.

With neither manifest present, the command validates component files, and the name of the directory determines where it looks:

| Directory you pass | What gets checked |
| :- | :- |
| Named `skills`, `agents`, or `commands` | The files inside it |
| Named `.claude` | Its `skills`, `agents`, and `commands` directories |
| Any other name | The same three directories under its `.claude` |

Consider a project folder, `my-project`, that contains no manifest:

```bash
claude plugin validate ./my-project
claude plugin validate ./my-project/.claude
claude plugin validate ./my-project/.claude/skills
```

The first two commands reach the same three directories, while the third covers only the skills.

One restriction applies to the third form. If the `skills`, `agents`, or `commands` directory that you name is a symlink, or if the `.claude` directory above it is one, Claude Code reports an error and checks nothing inside. Pass the path of the real directory.